**Q: Which Anthropic PHP SDK release got non-beta methods for analytics, spend limits and roles? Anything else in it worth knowing?**

Version 1.4.0, released on 2026-11-02. It added generally available (GA) methods for analytics, spend limits and RBAC (role-based access control) to the Anthropic PHP SDK.

Two more additions may affect your code. External Keys and Workspaces gained a `user_profile_id`. Session errors gained two types, `tool_use_limit_reached_error` and `compaction_limit_reached_error`, so any code that branches on a session's error type should account for those values.